A homework help app written in Go gets one-line vocabulary questions and long geometry proofs through the same text box. Its developer wrote a keyword classifier to guess how much reasoning each question deserves, and the guesses are often wrong.

Adaptive thinking on the Claude API hands that decision to the model: Claude decides dynamically when to think and how much. It is the recommended thinking mode for Claude 4.6+ models, and the one to use on Fable 5/5.1/5.2, Mythos 5/5.1/5.2, Opus 4.6+ and Sonnet 4.6+. In the Anthropic Go SDK it is set on `anthropic.MessageNewParams`:

```go
adaptive := anthropic.ThinkingConfigAdaptiveParam{Display: anthropic.ThinkingConfigAdaptiveDisplaySummarized}
thinking := anthropic.ThinkingConfigParamUnion{OfAdaptive: &adaptive}
// pass as Thinking: thinking
```

The developer still has a say in spending. Adaptive thinking is combined with the `effort` parameter, which trades cost against quality and appears in Go as `Effort` under `OutputConfig`.